**Why a Claude Code background session ignored a bypass request**

A background session in Claude Code can drop a launch-time request to skip permission checks and report this notice:

```text
Bypass permissions was requested at launch and ignored · if that was you, ~/.claude/settings.json needs "skipDangerousModePermissionPrompt": true
```

The cause is a missing record of consent: neither user settings nor managed settings showed that the bypass permissions warning had been accepted. The remedy takes two steps. First, add `"skipDangerousModePermissionPrompt": true` to the user settings file, `~/.claude/settings.json`. Second, launch a new background session. Since most tool calls run unreviewed in `bypassPermissions` mode, use it only in isolated containers or VMs.